Kwame, a data engineer at a retail analytics firm, gets an HTTP 400 back from the Claude platform while changing the setup of a working area that has storage configured. He wants to find the specific setting at fault without guessing.

The Claude platform Workspaces API has returned `storage_profile_mismatch`, which means that the Workspace's storage and its user profile don't match. The rule is that the Workspace and its storage must have the same user profile, or both must have none.

The error's details, a `StorageProfileMismatchErrorDetails` object, have two members:

- `error_code: "storage_profile_mismatch"`
- `field: string`

The `field` string names the storage setting that doesn't match the Workspace's user profile. Kwame should read that value first, then bring the storage and the Workspace to the same user profile or leave both without one.